**Moving to another platform doesn't leave the check behind**

Migrating an application from the Claude API to Microsoft Foundry, or to Claude Platform on AWS, lands it on another platform where the same thinking-block feature is listed as stable. That also holds for Amazon Bedrock, including bedrock-runtime, and for Claude Models on Google Cloud in its Anthropic managed and Google managed forms. The feature is the prefix check, the comparison of `system`, `tools`, and earlier messages for thinking blocks sent back to models with preserved thinking, Claude Mythos 5.1 among them.